A contractor who built a newsroom's fact-checking assistant has moved on, and a copy of the server API key is still on their laptop. The assistant runs on a self-hosted Claude Managed Agents server. The editors' tools no longer use the key, so the newsroom wants it to open nothing at all.

Setting `auth.refuse_server_api_key` to `true` makes the server refuse the server API key on every route. The default is `false`. The setting has no environment variable, so it goes in the YAML settings file, followed by a restart.

Two conditions matter before the switch. First, `true` needs at least one OpenID Connect issuer listed in `auth.issuers`. Second, every admin CLI command that takes the server API key fails from then on, so check runbooks and scheduled jobs for such commands ahead of the change.